The paginated events endpoint of Claude Managed Agents is a plain GET and not a long-poll, so it answers at once instead of waiting for new events:

```
GET /v1/sessions/{id}/events
```

It accepts the query parameters `page` and `limit`, and `limit` defaults to 1000. Should a call ever hang after the headers arrive, the likely causes are an accidental request to `GET /v1/sessions/{id}/events/stream` or a server-side stall. Report the hang; do not treat it as a client-configuration problem.